**Connect to Claude** buttons belong on the page that users see right after they sign in to your product. On Claude Platform, where signing in with Claude is a beta service, that sign-in doesn't add your connector to the person's Claude account, so the button gives them a direct route to adding it. Point it at your connector's listing URL, with your listing's slug in place of `SLUG`:

```text
https://claude.ai/directory/connectors/SLUG
```